Email sign-in solves two login problems in the Claude Duet desktop app. The first occurs when Google refuses to let a work account sign in. The second affects anyone whose account was made with Apple, and that person should look up the email address listed in their Claude account settings and enter it. This second workaround is needed because Claude Duet for Mac does not offer Sign in with Apple.